`docker compose restart cma-server` applies an edit to `compose.config.yaml`, the settings file of a self-hosted Claude Managed Agents server on Docker Compose. Run it from the directory that holds the file, then look at the service's state:

```bash
docker compose restart cma-server
docker compose ps cma-server
```

The second command should show `healthy`. This check is needed because the restart reports success even when the server is unable to start.